Reminding customers of visits, following up on estimates, collecting Google reviews, setting up Zapier, looking up jobs and taking in new leads each have their own component in one Claude marketplace plugin. In that order, the six are `appointment-reminders`, `estimate-follow-up`, `google-reviews`, `home-services-setup`, `job-lookup` and `new-lead-intake`. An item that runs at the start of a session, called `SessionStart`, comes with them. Together they are the listed contents of Zapier for Home Services.